**Uniform blocks, even with one system connected**

Having each read come back in the same form, as an uninterpreted block from a single system whose status has one meaning, is the greater reason the estate-and-tax-brief skill gives for using subagents, and running reads at once is the lesser. So the skill, part of Anthropic's Claude for Financial Advisors plugin, keeps dispatching when only one system is connected. Its CRM, estate-plan and tax reads are sent regardless of tool discovery, with a `NOT CONNECTED` return supplying the text where no tools turned up. Custodian, portfolio and alts platforms in Step 4 are read only if their tools were found.